A wedding florist came hoping for full automation of her supplier data and asks, a little disappointed, whether being told to download a spreadsheet herself means the setup has fallen short.

According to the build-connector skill in Anthropic's Small Business plugin, it often means the opposite. The skill states: "Recommending the manual step is often the right call, and owners respect being told which is which." The word is "often," so it is a judgment and not a rule for every case.

The reasoning comes from the skill's gotcha on choosing clever over boring: an owner cannot debug anything, so a fragile automation that later breaks is worse than a dull method that never does. In the skill's example, Claude explains that driving a web interface would break without warning when the page changes, then asks for a weekly CSV export instead.